The nf-core/sarek reference in Anthropic's Bio-Research plugin, written for version 3.7.1, groups three tools under CNV (copy number variation) callers and two under annotation.

CNV callers:
- `ascat`: copy number
- `controlfreec`: CNV detection
- `tiddit`: SV (structural variant) calling

Annotation:
- `snpeff`: functional annotation
- `vep`: Variant Effect Predictor

All five are names available to sarek's `--tools` parameter.